For tracking projects, the Operations plugin in Anthropic's knowledge-work-plugins repository comes with servers for Asana and for Atlassian (Jira). A user who works in Linear, monday.com or ClickUp has a tool that is named among the other options, not among the included MCP servers. Whichever one is connected, the plugin's files refer to it by the category placeholder `~~project tracker`.